**Canopy build plan: icons**

For icons, the Canopy build plan names the Lucide React library, with a default size of 20px, a small size of 16px, a large size of 24px and a 2px stroke width. It also assigns a symbol to each issue type in the JIRA-like app: Epic gets a lightning bolt, Story a bookmark, Bug a bug icon, Task a checkbox and Sub-task a smaller checkbox. The plan is the file `prompts/canopy/BUILD_PLAN.md` in Anthropic's archived `riv2025-long-horizon-coding-agent-demo` repository.